**The send-now key in Claude Code**

The send-now key arrived in Claude Code 2.1.275, released September 17, 2026. It was bound to ctrl+enter, with ctrl+x ctrl+s as a second binding. Pressing it interrupted the turn Claude was working on and sent every queued message at once. Sent and queued messages were shown in gray until the model received them, so the color told the user whether Claude had a message yet.